**System message diagnoses in preserved thinking**

`system_block_rerendered` means that a `role: "system"` message in the middle of a conversation was rendered again in place, so it differs from what was first sent. `system_blocks_stripped` means that several such messages were dropped. The Claude API reports both when it checks that the conversation before a replayed `thinking` block is unchanged. A transcript store that does not keep system messages is the typical cause. Persist these messages along with the transcript and replay them verbatim.